`Enabled` is the per-tool switch for the web tools of a Claude Managed Agents agent in the Go SDK, and it corresponds to `enabled` on `web_fetch` and `web_search`. Each tool has its own entry. Set it to true only when the job as described needs the web. General-purpose and open-ended jobs keep both tools off, and the user should be told how to switch them on.

```go
Configs: []anthropic.BetaManagedAgentsAgentToolConfigParamsUnion{
    {OfWebFetch: &anthropic.BetaManagedAgentsWebFetchToolConfigParams{Enabled: anthropic.Bool(false)}},
    {OfWebSearch: &anthropic.BetaManagedAgentsWebSearchToolConfigParams{Enabled: anthropic.Bool(false)}},
},
```